**When one breakpoint and one lifetime are not enough**

A travel assistant on the Claude API has tool definitions that never change, a fare summary refreshed daily, and a dialogue that changes each turn. Caching these separately takes more than one breakpoint, perhaps with different lifetimes. Automatic caching supplies only one, at 5 minutes or, with `ttl: "1h"` on the top-level field, 1 hour. The extra boundaries and per-block lifetimes come from explicit `cache_control` markers, with 1-hour entries placed before 5-minute ones.

```json
"system": [
  {"type": "text", "text": "<fixed rules>", "cache_control": {"type": "ephemeral", "ttl": "1h"}},
  {"type": "text", "text": "<today's fares>", "cache_control": {"type": "ephemeral"}}
]
```